Human PD-L2, UniProt accession Q9BQ51, is the closest paralogue of PD-L1. The Binder Gauntlet sample in Anthropic's life-sciences repository fetches its sequence as `controls/Q9BQ51.fasta`. Its use is optional: the IgV domain of PD-L2 is the counter-target for users who want a selectivity screen, which corresponds to the gauntlet's specificity check, A6.